**Q: After running a tool in a streamed Claude conversation, I only need to send the tool results back, correct? Python SDK, own loop.**

The history needs two new entries, in order: first Claude's own turn as an `assistant` message, then your `tool_result` blocks as a `user` message. Each pass of a manual streaming loop on the Claude API opens a stream, consumes the events, fetches the accumulated message, and decides what to do from `stop_reason`:

```python
while True:
    with client.messages.stream(
        model="claude-opus-5-6", max_tokens=64000, tools=tools, messages=messages,
    ) as stream:
        for event in stream:
            ...  # display output
        response = stream.get_final_message()

    # branch on response.stop_reason; on "tool_use", build tool_results
    messages.append({"role": "assistant", "content": response.content})
    messages.append({"role": "user", "content": tool_results})
```

This hand-written pattern is for cases where you need per-token streaming with tools and aren't using the SDK's tool runner.